**"Use system shortcuts" permission for computer use**

"Use system shortcuts" is a permission that computer use in Claude Desktop needs for certain Windows key combinations. Version 5.1231.0, released on 2026-11-10, changed computer use on Windows so that the permission is required before it presses the Windows key together with Tab, with a number key or with a symbol key.